**Q: How could a paid speed-up like fast mode ever pass a "no extra cost" limit on a Claude application?**

By being paired with savings. The limit applies to total cost per task, not to each change, so a lever that costs money may be tried alongside something that could bring the total back to today's cost or lower, such as a smaller model or fewer output tokens. The pairing counts only when two conditions are met: its measured total stays within the limit, and quality holds on your eval. `/claude-api latency-optimize` tries only the most promising pairings, inside the testing budget you approved. When a pairing doesn't qualify, the lever is described with its price instead.